`organization_id` is an optional query parameter of Get Plugin (`GET /v1/organizations/plugins/{plugin_id}`) in the Claude API's Plugins API for Claude Enterprise organizations. It selects a child organization to read instead of the organization in which the key was created. This works for a key with the `read:org_audit` or `read:compliance_org_data` scope that was created for all of a parent organization's linked organizations, and the target must be a child of that parent. The value is a string: the organization's UUID or its `org_`-prefixed ID.